After swapping out one function, the maintainer of a community garden plot-booking site noticed that logins still worked and assumed nothing else had changed. The function was her authentication library's token request, which she had rewritten by hand to sign members in with Claude, a beta service whose behavior can change.

That swap can have a side effect. When an app replaces the library's token request with its own, the library might stop performing two sets of checks. One is on the callback, where the returned `state` and `iss` values are verified. The other is validation of the ID token that `auth.claude.com` returns, including its signature. NextAuth.js v4 skips them in this situation.

She therefore makes those checks in her own code: `state` and `iss` when the callback arrives, then full ID token validation with the signature, before any account is created or linked.